**Everyday actions that change a file and end a watch**

Choosing "Yes, and don't ask again" at a permission prompt makes Claude Code write `.claude/settings.local.json`. Running `git remote add`, `git branch -u`, or `git push -u` alters git's settings. Opening the repository in an editor such as VS Code, or switching back to it, can put a new setting in `.git/config`. Changes like these end a `/ship` or `/steward` watch, Claude's follow-up on a pull request, with a reason such as `a file that gh, git, or /steward relies on changed`. Look over what changed before you restart with the command in the `Stopped watching` line.